`download_and_combine_parquet_files` is a Python function defined in the Claude Cookbook tutorial "How to build a RAG system using Claude and MongoDB" (March 6, 2024). Its first parameter, `parquet_file_urls`, is a list of URL strings, each pointing to a Parquet file that contains a sub-collection of the tech-news-embeddings dataset. Its second, `hf_token`, is a string holding a Hugging Face authorization token, which can be created or copied from the Hugging Face platform.

```python
def download_and_combine_parquet_files(parquet_file_urls, hf_token):
```